# Worked example: tracing one call through the Claude Cookbook zoom handler

Take a timeline chart of 5152x1000 pixels and a high-resolution-tier model such as `claude-sonnet-5`, whose limits are 2576 pixels per side and 4784 visual tokens (one token per 28x28-pixel patch). The Python zoom tool recipe in the Claude Cookbook resizes the chart with `prepare_image()` before upload, so Claude sees a 2576x500 copy, called the view.

Claude asks for the region (100,50)-(400,200). The handler receives the full-resolution image together with the view's size, since the view defines the coordinate space of the four numbers:

```python
result = handle_zoom(original, (2576, 500), x1=100, y1=50, x2=400, y2=200)
```

After checking the region, the handler runs these lines, with `view_w` equal to 2576:

```python
scale = original.width / view_w
box = (round(x1 * scale), round(y1 * scale), round(x2 * scale), round(y2 * scale))
cropped = original.crop(box)
zoomed = cropped.resize(zoom_size(cropped.width, cropped.height), PILImage.Resampling.LANCZOS)
```

The factor is 5152 / 2576 = 2. One factor serves both axes because the earlier resize preserved the aspect ratio. The box becomes (200, 100, 800, 400), a 600x300 crop of the original.

Next, `zoom_size(600, 300)` returns `resized_size(600 * 10_000, 300 * 10_000)`. The helper `resized_size()` shrinks oversized dimensions to the largest aspect-preserving size within the limits, so the inflated input settles at 2576x1288, which costs 92 x 46 = 4232 visual tokens.

The returned list holds two blocks. The text block reads:

```
Zoomed into (100,50)-(400,200) of the image you see at 2576x500px: a 600x300px region of the original, returned magnified to 2576x1288px.
```

The second is an image block whose `source` has `"type": "base64"`, `"media_type": "image/jpeg"` and `"data": pil_to_base64(zoomed, "JPEG")`, where `pil_to_base64()` is the recipe's Pillow-to-base64 encoder.